**Decision Guide: Does Vanguard Advisor Tools Fit the Task?**

Vanguard Advisor Tools is a Claude marketplace connector that gives Claude access to Vanguard's model portfolio data and content. Five questions show whether it suits a given piece of work.

**Is the work an advisor's research or comparison?** If so, it matches the stated purpose. The connector is meant for advisors, and its marketplace listing says that it lets them research and compare solutions and "move from analysis to implementation with conviction."

**Is the needed data public, and is it US model data?** Both conditions must hold. The connector exposes only publicly available US model data, so non-public data and non-US model data fall outside its scope.

**Does the task require changing something through the connector?** Then it does not fit. Vanguard Advisor Tools is read-only, which means that it retrieves data rather than modifying it.

**Does the task depend on getting client or account details from the connector?** It cannot supply them. The listing's Data Scope statement says that the connector does not access, return or store any client information, account information or personally identifiable information (PII).

**Is the goal to obtain investment advice?** The listing rules that use out with this notice: "Third-party tools are provided for informational purposes only and do not constitute investment advice."

The fitting case is an advisor who wants to read and compare public data on Vanguard's US model portfolios inside Claude, treating the results as information.